**Inherited an EFS bucket with a role called `anthropic-efs-ingest`. Anything special when repairing it?**

*The previous owner left, access is broken, and I have more than one setup file lying around.*

Yes. A name like `anthropic-efs-ingest` means the IAM roles for this customer-owned Amazon S3 bucket have fixed names. In Enterprise Frontier Safeguards (EFS, beta), such a setup is restored as the same setup. Don't move it to a different setup file as part of the repair.

Find out which file was actually deployed and use that one as your reference. Then follow the usual path for the tool involved: call on your Anthropic account team at once for CloudFormation, rerun the apply in the original folder for Terraform, or re-create the roles with identical names for your own tooling.